On a ski resort's staff assistant, lift operators ask questions in bursts, then go quiet for half an hour. The developer, working with the Claude C# SDK, marked the long operations handbook for reuse and has considered sending dummy requests on a timer to keep it available across the gaps.

Prompt caching has a setting for this. `CacheControlEphemeral`, the object that marks content for caching, has an optional `Ttl` (time to live) property for the cache lifetime. It is set with `Ttl.Ttl1h` for one hour or `Ttl.Ttl5m` for five minutes. A half-hour gap points to the one-hour value:

```csharp
System = new List<TextBlockParam> {
    new() {
        Text = handbook,
        CacheControl = new CacheControlEphemeral { Ttl = Ttl.Ttl1h },
    },
},
```

The short form of that value is `new() { Ttl = Ttl.Ttl1h }`. Because `Ttl` is optional, `new CacheControlEphemeral()` with no lifetime is also valid.